**Am I right that the Notra plugin for Claude has tools for both brand identity and posts, not only for tracking AI search visibility?**

Yes. Notra's Claude Marketplace listing names three tools for brand identity and three for posts:

```
generate_brand_identity
get_brand_identity
delete_brand_identity

create_post
generate_post
delete_post
```

Going by the names, a brand identity can be generated, retrieved or deleted, and a post can be created, generated or deleted. Note that create_post and generate_post appear as two separate tools. Notra's description also says that, after seeing who gets cited instead of your brand, you produce content and suggest backlinks.